**Tracing a missing group, role, or organization with list endpoints and the Activity Feed**

Suppose an integration holds a stored `group_id` and the Claude Compliance API now replies 404 with `Group not found.` To learn whether the ID is still valid, look for it in the results of the list endpoint for groups. Then compare it with recent group activities in the Activity Feed. Roles and organizations follow the same routine: query the list endpoint for that resource type, and review its recent activities in the Activity Feed.